**OpenAlex and its connector for Claude**

OpenAlex is an index of the world's scholarly research that is both free and open. Its listing in the Claude marketplace puts the collection at more than 250 million works, a term that takes in journal articles, preprints, books and datasets. Alongside the works, the index records the citations that connect them and holds 100 million+ author profiles. Those profiles are linked to the institutions, journals, funders and topics behind the research. The nonprofit OurResearch maintains the data, which is licensed CC0.

The OpenAlex connector brings this index into Claude. As the listing describes it, the connector lets Claude "search the literature the way a librarian would." Three sample requests illustrate the idea: the most-cited papers on a topic since a given year, recent open-access reviews, and everything that a lab has published.

What comes back has two levels of detail. According to the listing, every result carries these fields and arrives ready to cite:

- title and authors
- venue and year
- citation count
- field-weighted citation impact
- open-access link
- abstract

A full record goes further. It names every author together with affiliations and ORCID, and it adds funding, topics and citations by year. A reader who asks Claude for the most-cited papers on a topic therefore sees the citation count and the field-weighted citation impact beside each title, while the year-by-year citation history belongs to the full record.